An invoice-processing service catches every timeout in one handler and retries. Its developer wonders whether that is safe for the call that renews a customer's Claude credentials.

It isn't, because Linked billing in Claude Platform OAuth (beta) treats two timeouts differently when you refresh a customer's tokens at `auth.claude.com`.

A connect timeout, or any other failure to reach `auth.claude.com`, means that the refresh token wasn't sent. Send it again later.

A read timeout means that the request went out and no answer came in time. The refresh might still be running, so don't send the token again. A refresh replaces the token that was sent, and a replaced token that arrives after 30 seconds ends the customer's connection.

Split the handler in two. After a read timeout, or a lost answer that you can't recover, stop refreshing that customer and link them again.